Configuration files at a network-equipment reseller can be huge, and the developer's Claude agent opens them to look for misconfigured ports. He wants a say in how much text comes back when the agent views a big file, since a cut-off that suits one customer's files does not suit another's.

The text editor tool on Claude Platform has a version with this control. Anthropic released it on July 28, 2025 under this identifier:

```
text_editor_20250728
```

The update added a parameter named `max_characters`, which controls the truncation length when viewing large files. Truncation length is the point at which the displayed content is cut off. The parameter is optional, so he can set it where he needs a particular length and omit it elsewhere. The same release fixed some issues from previous versions of the text editor tool, which is a second reason to move his agent to `text_editor_20250728`.